Nadia, a developer building an agent that hands off slow jobs over MCP, remembers that the Agents WG handled the background-job extension. She drafts a lifecycle question for that group, and a colleague tells her it is the wrong place.

Her colleague is correct. On 2026-10-16, the Triggers and Events WG was renamed the Tasks and Events WG, and the Tasks scope moved to it from the Agents WG along with its leads. Tasks is the `io.modelcontextprotocol/tasks` extension, MCP's foundation for durable asynchronous execution. Nadia's question about its lifecycle therefore goes to the MCP Tasks and Events Working Group, which owns the protocol surface. Evaluating agent-backed use cases, and a possible Agents Extension, belongs to the Agents IG, which supplies use cases and requirements to the working group.